Farida runs IT for an architecture firm and wrote a small script that grants more spending room to colleagues who ask for it. One run came back with HTTP 403, and her error handler had no branch for it.

Her script calls the Claude Admin API's Approve Spend Limit Increase Request endpoint, `POST /v1/organizations/spend_limit_increase_requests/{spend_limit_increase_request_id}/approve`, which approves a pending request and writes a per-user spend limit for the requester. This endpoint has exactly one error code of its own: `sandbox_egress_restricted`, and it arrives with HTTP status 403. Farida adds a branch that reads `error.details.error_code` from the response body and checks it for `sandbox_egress_restricted`. She keeps a fallback branch as well, because the endpoint can also return the Claude API's general HTTP errors.